One tool, `explore`, makes up the entire tool list of the Claude marketplace plugin for looking up Infobip's docs from Claude. No second tool appears beside it on the listing. The plugin that shows this one-item list is Infobip Documentation, which lets users find, browse and reference Infobip's API guides, setup instructions, release notes and product documentation.